A pharmacist who manages her own brokerage portfolio wonders how much of it she could review from a conversation with Claude: what she holds, how it is divided, and how it has performed. Her portfolio is tracked in Copilot Money, a personal finance app that covers investments along with spending, budgets, and net worth. The Copilot Money connector for Claude lists nine investment tools, each starting with `get-investment-`:

```
get-investment-holdings
get-investment-aggregated-holdings
get-investment-allocation
get-investment-balance-history
get-investment-performance
get-investment-benchmarks
get-investment-benchmark-performance
get-investment-holding-price-history
get-investment-top-movers
```

The names cover holdings, allocation, balance history, performance, benchmarks, holding price history, and top movers. She adds the connector from the Claude marketplace listing, signs in with the OAuth login standard, and asks questions that are answered from her own Copilot Money data. The connector is currently read-only.